Batch API requests to Claude Opus 4.8 get a 50% discount on input and output, and prompt cache writes for that model cost $6.25 per million tokens for the 5-minute cache or $10 for the 1-hour cache. A developer who needs such batch and caching figures as part of the whole Claude price list finds them at https://platform.claude.com/docs/en/about-claude/pricing, which is the Claude Platform Pricing page.